A contributor adding internal code to the Anthropic C# SDK (anthropics/anthropic-sdk-csharp) chooses its location by how widely it is used. If it supports a single feature, CLAUDE.md places it beside that feature in an internal sub-folder or sub-namespace, with `Helpers/Fallbacks/*` as the example. If it cuts across features, it follows the precedent of `StreamedToolInput`, `LazySseBody` and `JsonNodes` and lives under `src/Anthropic/Core/`, in the `Anthropic.Core` namespace.